# How to run local MCP servers from a TypeScript agent

This procedure uses the TypeScript Claude Agent SDK to start Model Context Protocol (MCP) servers over stdio. A stdio server is a process on your own machine that communicates through stdin and stdout.

**1. Give the launch command.** Put the executable in `command` and its arguments in `args`. Swap `/Users/me/projects` for a directory on your machine, because the path must exist for the filesystem server to start.

**2. Allow the tools.** List full tool names in `allowedTools`. The two names below permit reading files and listing directories.

```typescript
const options = {
  mcpServers: {
    filesystem: {
      command: "npx",
      args: ["-y", "@modelcontextprotocol/server-filesystem", "/Users/me/projects"]
    }
  },
  allowedTools: ["mcp__filesystem__read_file", "mcp__filesystem__list_directory"]
};
```

**3. Supply credentials where a server needs them.** Most MCP servers must authenticate before they can reach an external service. API keys, tokens and similar credentials go in an `env` field next to `command` and `args`. `<MCP_SERVER_PACKAGE>` is a placeholder for the server's package name.

```typescript
const options = {
  mcpServers: {
    "api-server": {
      command: "npx",
      args: ["-y", "<MCP_SERVER_PACKAGE>"],
      env: {
        API_KEY: process.env.API_KEY
      }
    }
  },
  allowedTools: ["mcp__api-server__*"]
};
```

**4. Optionally, describe the server in `.mcp.json`.** The SDK can also take servers from a `.mcp.json` file loaded through `settingSources`. In that file you write `${API_KEY}`, and the reference is expanded to the environment variable's value at runtime.

```json
{
  "mcpServers": {
    "api-server": {
      "command": "npx",
      "args": ["-y", "<MCP_SERVER_PACKAGE>"],
      "env": {
        "API_KEY": "${API_KEY}"
      }
    }
  }
}
```

The same expansion works inside the `headers` of a remote server entry, as in `"Authorization": "Bearer ${API_TOKEN}"`.